Over 18,000 quality-checked cottages across the UK is the pool that one Claude marketplace listing says it draws on. A person describes the holiday cottage they are looking for in their own words and is shown what is available, and they can keep asking if they need more detail or want to see alternatives. These claims come from the listing for Cottages, a plugin that can be added to Claude.